**What happens in Keycloak if an upgrade changes the `sub` or `platform` value in the grants from our self-hosted Claude Managed Agents deployment? I figured it would pick up the new values.**

It won't. Grants fail until you update the realm. For a new `sub`, update the users' links: each agent's Keycloak user is linked to the deployment's provider on the **Identity provider links** tab, with the grant's `sub` as **User ID**. For a new `platform`, update the client profile, whose `jwt-claim-enforcer` executor limits that claim to `managed_agents`.

Because of this, the deployment's operator should tell the Keycloak administrator about such a change before an upgrade. The realm's tests also need repeating after any upgrade, while no agent works.